**`--aws-sigv4` in the List Sessions (Amazon Bedrock) curl call**

`--aws-sigv4` is the curl option that signs the example request to List Sessions, the beta Claude Managed Agents endpoint on Amazon Bedrock, with AWS Signature Version 4 (SigV4). It works together with `--user`, which supplies the AWS credentials:

```bash
--aws-sigv4 "aws:amz:$AWS_REGION:bedrock" \
--user "$AWS_ACCESS_KEY_ID:$AWS_SECRET_ACCESS_KEY"
```

In the signing string, `$AWS_REGION` is the AWS region and the final segment, `bedrock`, is the signing service name. The `--user` value joins the access key ID and the secret access key with a colon.